**A progress display that sometimes has nothing to show**

A UI that fills in `city`, then `check_in`, as a hotel search streams will work for some Claude API requests and sit empty until the call ends for others. Delivery at the end happens, for example, when the request uses a JSON output format or when Inference hooks govern it. Parameter-by-parameter delivery is the other possibility. Both are expected for tools defined with `strict: true`, so plan for each.